A destination's page in the Claude Console is where a Claude API telemetry destination, an OTLP endpoint for OpenTelemetry spans, is changed. Open it by clicking the destination on the OpenTelemetry settings page while the **Workspace** filter shows **All**, change the settings, and click **Save**. The page also offers **Disable** or **Enable**, plus **Delete** in the **More actions** menu. After a destination is disabled or deleted, deliveries stop within about a minute.